**If I poll for tickets and skip webhooks, I can leave my Claude routing code as a bare script, correct? Services are only for receiving webhooks.**

No, both integration approaches need your script wrapped in a service. That holds for push-based integration, where the support ticket system sends a webhook event to your routing service and the service classifies the intent with Claude and routes the ticket. It holds equally for pull-based integration, the polling design you describe, where your code pulls the latest tickets on a schedule and routes them at pull time. What distinguishes push is the need to expose a public endpoint. Plan on building the service whichever approach your ticketing system's APIs lead you to.